Finding and installing community legal skills in Anthropic's Claude for Legal passes through a trust gate. Searching the watched registries is done with `/legal-builder-hub:registry-browser` (Skill Registry Browser). Installing a chosen skill, with trust checks and skills-QA applied, is done with `/legal-builder-hub:skill-installer` (Skill Installer). Evaluating a skill against the Legal Skill Design Framework is done with `/legal-builder-hub:skills-qa` (Skill QA). The plugin that supplies these agents is `legal-builder-hub`.